**Four mistaken beliefs about SPIRE and the Claude API**

Under Workload Identity Federation, a SPIFFE workload presents a JWT-SVID (its signed identity token), and an Anthropic federation rule decides whether to accept it. These beliefs lead to broken or overly open setups.

**"A trust-domain wildcard only admits my service."** A `subject_prefix` of `spiffe://prod.example.com/*` matches each workload in that trust domain, whether or not it was meant to call the Claude API.

**"The `audience` matcher can be skipped."** A rule with no `audience` accepts JWT-SVIDs issued for any audience. That includes tokens a workload requested for an unrelated relying party, meaning some other service that consumes its tokens. Set `audience` on every rule, and have spiffe-helper or the SPIFFE Workload API call request the identical value. Anthropic then rejects SVIDs meant for someone else:

```json
"match": {
  "subject_prefix": "spiffe://prod.example.com/ns/inference/sa/worker",
  "audience": "https://api.anthropic.com"
}
```

**"Any shell on the node can fetch a test token."** The SPIFFE Workload API attests the process that calls it. From an unattested host shell, `spire-agent api fetch jwt` answers `no identity issued`. No other failure is as common during verification.

**"If SPIRE issued the token, Anthropic's exchange will accept it."** The token's `iss` claim comes from SPIRE Server's `jwt_issuer` setting, and it has to agree with the URL registered as the federation issuer at Anthropic. A mismatch between those two values is the most frequent SPIRE-side reason for a failed exchange, so compare them first when a token that SPIRE issued without complaint is refused.